**Q: I assumed fast mode shipped in the same Anthropic Python SDK release as Claude Opus 4.6. I'm on 0.78.0, so I should have it, right?**

You are one release short. Version 0.78.0 of the Anthropic Python SDK, released on 2026-02-05, brought Claude Opus 4.6 and adaptive thinking, along with other features. Fast mode was a separate change: version 0.79.0 enabled it for `claude-opus-4-6` two days later, on 2026-02-07.

On 0.78.0 you have SDK support for the Opus 4.6 model and for adaptive thinking. For fast mode with `claude-opus-4-6`, upgrade to 0.79.0, the release that enabled it. The 0.79.0 change named only `claude-opus-4-6`.